Picture a chat interface that streams Claude's output, lists several fallback models, and still shows a refusal at the end of a stream. Unused models do not guarantee a retry here. Some refusals lack the credit token that the beta client-side fallback middleware depends on to continue a stream on another model. The developer has two options: repeat the request with streaming off, or write code that handles the refusal directly. The exact cases vary from one SDK to another.